The `type` property of `APIStatusException` classifies a failed Claude API call so that PHP code can act on the kind of error. The class belongs to the Anthropic PHP SDK, with the full name `\Anthropic\Core\Exceptions\APIStatusException`. Values of the type include `"rate_limit_error"` and `"overloaded_error"`, among others, and the string is read from its `value`.

```php
try {
    $client->messages->create(...);
} catch (\Anthropic\Core\Exceptions\APIStatusException $e) {
    echo $e->type?->value; // "rate_limit_error", "overloaded_error", etc.
}
```